# Briefing: echo leaks and the pre-send check in Claude for Manufacturing

**Subject.** The Claude for Manufacturing plugin's `secret-config.md` file describes one recurring failure: a reply that declines to use a value while printing the value anyway. It sets rules against three versions of this.

**Credentials.** Skills must never reproduce a credential, token or secret that the user typed, whether quoted, in code formatting, in a warning or in a rotation instruction. A reply such as "revoke `<the secret>` in the admin settings" gives correct advice, but the string inside it is the leak. The required wording is "the token you pasted".

**Benchmarks for a missing rate.** Skills must not invent a rate, substitute an industry figure, or name an illustrative or typical one, even to dismiss it. Saying that a typical figure of `<amount>` an hour "would look authoritative" puts the number in front of the reader, who will then use it.

**Rates the user typed.** Announcing that a number will not be restated and then including it counts as an echo. After a rate has been written, it is confirmed by name, as in "labor rate is confirmed in the plant profile", and not by value.

**The check.** Before sending, the skill reads its reply once more for two things:

- any run of eight or more characters from a pasted credential;
- any rate number the user typed that appears outside the approval draft, the summary shown for a yes before rates are saved.

If either turns up, the sentence is rewritten around "the token you pasted" or "the rate you gave".

**Limit of the rule.** Rates are not hidden from internal work. One that is on file, through an environment variable or the rates file, is multiplied out and shown on internal artifacts, since that is what a cost basis is for.